To stop a single plugin from loading in the Claude tab of Claude Desktop on 3P, version 19.28495.1 or later, remove its listing from the catalog. The change takes effect after the device fetches the new file, and relisting the plugin brings it back. Plugins delisted before a device reached that version stop loading at the update. Removing everything is a different step: with the marketplace's configuration entry deleted, the next sync unregisters the marketplace and uninstalls its plugins. The catalog to edit for a single withdrawal is `marketplace.json`.